Controlling your own streams in a Zoom Video SDK app for Windows starts with a getter on the root object, `IZoomVideoSDK`. Video comes from `getVideoHelper()`, audio from `getAudioHelper()` and sharing from `getShareHelper()`. Chat and user management use `getChatHelper()` and `getUserHelper()`. The remaining getters are `getRecordingHelper()`, `getCmdChannel()`, `getLiveStreamHelper()`, `getPhoneHelper()` and `getLiveTranscriptionHelper()`. The Zoom plugin in Anthropic's knowledge-work-plugins repository labels this group the Level 1 core helpers.

```cpp
sdk->getVideoHelper()->startVideo()
```